**Q: I've got a Sentry issue ID and want the actual occurrences behind it, ideally with stack traces. Which call is that?**

Use `GET /api/0/organizations/{org}/issues/{issue_id}/events/`, which the `sentry-api` skill reference in Anthropic's claude-tag-plugins repository describes as listing the events in the issue. Adding `full=true` includes stack traces in the list:

```
GET /api/0/organizations/{org}/issues/{issue_id}/events/?full=true
```

The other parameters are `query` (a filter within the issue's events), `environment`, `statsPeriod`, `cursor`, `per_page`, and `sample=true`, which returns events in pseudo-random order. When one event is enough, three paths under the issue each return a single event: `events/latest/`, `events/oldest/` and `events/recommended/`.